Retailers send promotions from the same domains as their shipping notices, so Kofi's sender-only rule pings him for every sale announcement. The Package Tracking Watcher, a TypeScript listener (a script run on each received email) in the Claude Agent SDK email agent demo, demands that two tests pass together:

```typescript
const from = email.from.toLowerCase();
const subject = email.subject.toLowerCase();

const isPackageEmail =
  from.includes("amazon.com") ||
  from.includes("fedex.com") ||
  from.includes("ups.com") ||
  from.includes("usps.com");

const hasTrackingKeywords =
  subject.includes("shipped") ||
  subject.includes("delivered") ||
  subject.includes("out for delivery") ||
  subject.includes("tracking");

if (!isPackageEmail || !hasTrackingKeywords) return;
```

A promotion from `amazon.com` with none of the four subject phrases is skipped. So is a "shipped" notice from a sender outside the four listed domains, which means that Kofi must extend the list if he uses another carrier. Both values are lowercased, so capitalization does not matter.